Backfilling a new data warehouse with past Claude Code metrics takes at least one request per day of history, because each query covers a single UTC date. Those requests add no charge, and the older days can still be fetched. Anthropic makes the Claude Code Analytics API free to call and keeps its historical data available through the endpoint, with no specified period after which it is deleted.